Marisol, who owns an IT support firm, asks Claude to log a client call against the right sales opportunity, but nothing open in HubSpot clearly matches that client. She half expects a new record to be made to hold the note.

The `crm-autopilot` skill, in Anthropic's small-business plugin, tells Claude never to create a deal on the owner's behalf. When the matching open deal can't be resolved, Claude is to ask which existing deal to log to, or whether to skip logging for now. The skill's gotchas reference shows the wording:

> No open deal found for Sarah Lin at Acme. Which deal should I log this to? Options: (1) Acme Q2 Expansion (closed-won Feb), (2) Acme Renewal 2027 (open). Or do you want to skip logging for now?

The reason given is that duplicate deals are very hard to untangle in HubSpot.